**Questions and answers on the saas-msa-review skill**

The saas-msa-review skill is the part of the commercial-legal plugin, in Anthropic's claude-for-legal repository, that guides Claude through SaaS subscription agreements.

*Why does SaaS get its own review skill?*
The skill's position is that subscriptions differ in risk from one-time vendor contracts. Spending compounds with each renewal, data piles up, and the cost of switching rises month by month.

*Do the same rules hold everywhere?*
No. The skill describes auto-renewal notice requirements, price-escalation caps, data-portability mandates and subprocessor rules as jurisdiction-sensitive. It points to material divergence among California, New York and the EU, and notes that in some states an auto-renewal statute overrides what the parties wrote in the contract.

*How can a reviewer tell where a cited law came from?*
Each statute, regulation or case must carry a tag. Citations from a legal research connector are marked `[Westlaw]`, `[statute / regulator site]` or the MCP tool name. Those from the counterparty draft or house files are marked `[user provided]`. Web results get `[web search — verify]`, and anything recalled from training data gets `[model knowledge — verify]`. The `verify` citations have higher fabrication risk and should be checked ahead of the rest. Claude may never strip or collapse the tags.

*Where does the review go when a team organizes work by matter?*
With matter workspaces enabled, Claude loads the active matter's `matter.md` for its context and overrides, and saves outputs under `~/.claude/plugins/config/claude-for-legal/commercial-legal/matters/<matter-slug>/`. Another matter's files are off limits unless `Cross-matter context` is `on`.